A materials engineer, Kenji, asked Claude Science in Claude for an interactive chart of his stress measurements. The points crowd together near the failure region, and he has been estimating numbers by squinting at the axis.

He doesn't need to guess. Animations and interactive visualizations from Claude Science, meaning interactive charts, networks, 3D views, and maps, offer two ways to look closer. Kenji can zoom in to spread out the dense area, and he can point to the data to read its values directly.

These controls work when he opens the chat on a computer and selects the result in Claude's answer. A phone or tablet would show only a picture of the result or its text.